A pool of 22,000+ providers, described as having diverse backgrounds and specialties, is what a person seeking either therapy or mental health medication-management options can choose from, according to the Claude marketplace listing for Rula. Which of those providers are available differs with the person's location and insurance. Rula offers this through a connector added to Claude, and it states that emergencies should not be handled with that connector.